A 400 in response to `user.tool_confirmation` in Claude Managed Agents can come from confirming a call that the server had already denied under the `auto` policy. No client decision is awaited for such a call, since the agent receives an error tool result while the session continues. The event shows `'high_risk'` or `'indeterminate'` in `evaluation.evaluated_permission.reason_code`, and it is recognizable by `evaluated_permission === 'deny'`.